**Our outbound proxy allowlists URLs per method. This service must be able to read from the Claude Files API but never upload or delete. What do I allow?**

Allow `GET` on three paths, which together make up the read side of the Files API:

- `/v1/files` is ListFiles and returns the list of files.
- `/v1/files/{file_id}` is GetFile and returns the metadata of a single file.
- `/v1/files/{file_id}/content` is DownloadFile and returns that file's content.

Your rules have to match on method as well as path, because two of these paths also serve writes. `POST /v1/files` is UploadFile, and `DELETE /v1/files/{file_id}` is DeleteFile. If the service only needs to see which files exist, allow the first two `GET` paths and leave out the `/content` one.